A software developer who holds several patents plans to add code to Anthropic's k12-teacher-skills project. He worries that signing Anthropic's terms would open up every patent he holds.

Section 3 of the k12-teacher-skills Individual Contributor License Agreement (CLA), version 2.2, is narrower than that. A Contributor grants Anthropic and recipients of software it distributes a perpetual, worldwide, non-exclusive, no-charge, royalty-free patent license, irrevocable except as stated in that section. It allows them to make, have made, use, offer to sell, sell, import, and otherwise transfer the Work, meaning the products Anthropic owns or manages. The license applies only to patent claims that the Contributor can license and that are necessarily infringed by the Contribution alone, or by its combination with the Work to which it was submitted. The developer's claims that fall outside that description are not licensed.